Turning traces back on for an Anthropic OpenTelemetry destination takes an explicit `enabled = true` in Terraform. Dropping the argument does not restore the default, because the destination holds on to whatever value it already has. The default of true applies when the destination is created, and null is never an accepted value. The switch in question is `enabled`, within the `traces` attribute of the Anthropic Terraform provider's `anthropic_telemetry_destination` resource.

```terraform
resource "anthropic_telemetry_destination" "example_telemetry_destination" {
  endpoint_url = "https://gateway.example.com"
  workspaces   = { all = {} }
  traces       = { enabled = true }
}
```